**Launch checklist: a scheduled Claude Managed Agents job that uses an MCP server**

Use this list before turning on a weekly scheduled run in Claude Managed Agents, a beta feature, where the agent reaches an MCP server with an OAuth credential.

- [ ] **Subscribe to `deployment_run.failed` and `deployment.paused`.** These two webhooks are where you see scheduled runs that fail to start a session.
- [ ] **Subscribe to `vault_credential.refresh_failed`.** It tells you that an MCP OAuth credential cannot refresh.
- [ ] **Subscribe to the session webhooks.** `session.status_idled`, `session.budget_reached`, and `session.status_terminated` report sessions that go idle, reach a budget, or terminate. A budget's amount is in cents, so "500" is $5.
- [ ] **Verify signatures.** The endpoint checks the signature on every webhook delivery.
- [ ] **Schedule a session listing.** You can miss a delivery, so list sessions regularly and check the idle ones. With async tools, check `running` sessions too.
- [ ] **Plan for accumulating sessions.** History is kept until you delete the session. Before deleting one, copy its events to your logs with the events API and download the produced files you want.
- [ ] **Write down what outlives the sessions.** Deleting a session does not remove the files you uploaded, your memory stores, or your vaults. When the job is retired, delete each of these separately.